**Decision Guide: Where Does This Content Belong in a Claude Skill?**

A Claude skill is a folder with a required SKILL.md file and several optional subfolders. In Anthropic's guide to building skills for Claude, each part has its own purpose and loads under its own conditions, a design called progressive disclosure. These questions sort a piece of content into the right place.

**Does Claude need it to know when to use the skill?** Put it in the YAML frontmatter of SKILL.md. This first level is always loaded in Claude's system prompt, and its job is to provide just enough information for that decision without bringing the entire skill into context.

**Is it part of the full instructions and guidance?** It belongs in the SKILL.md body, the second level, which the guide says is loaded when Claude thinks the skill is relevant to the current task.

**Is it supporting material needed only some of the time?** Bundle it as an additional file within the skill directory. These linked files form the third level, and Claude can choose to navigate and discover them only as needed.

For bundled material, the guide names three optional folders by type of content:

- Executable code (Python, Bash, etc.) goes in `scripts/`.
- Documentation to be loaded as needed goes in `references/`.
- Templates, fonts and icons used in output go in `assets/`.